Lovable, which Anthropic's webinar page describes as "a leading app development platform", is the company that tells its story in "Building for production ready use-cases: How Lovable scales with Claude". In that on-demand webinar, Lovable shares its real-world experience of implementing Claude in production for its users. According to the page, the account includes "measurable improvements in development velocity and code quality".